**Compromised MCP tunnel (Claude Enterprise)**

A compromised MCP tunnel in Claude Enterprise is dangerous because of what two stolen items allow together. If an intruder obtains the tunnel's connect token and also a certificate's private key from the tunnel stack (the software your organization runs in its clusters or hosts), that intruder can run a proxy that Anthropic trusts and read your requests. The response to a compromise has two parts: the tunnel is shut down, and it is then replaced.